A stopwatch print statement around the main call was how the developer of a gym workout-plan builder judged whether her Claude API change helped. Yesterday's average looked higher than today's, so she nearly shipped it.

The claude-api skill's `latency-optimize` workflow handles timing through a measuring reference, consulted once something is going to be timed. It covers four things: what to log, percentiles, comparing two versions, and the probe script `latency_probe.py`, which times one request shape without running the app.

Her day-over-day comparison breaks one of the workflow's ground rules. The current setup is timed beside the change within one run, on the same tasks and from the same client, never against an earlier number. Results are phrased for the people waiting, as in "the slowest 1 in 10 replies take 14 s", and a gap inside the noise is reported as "can't tell".